**What would I be giving up by posting to Zoom Team Chat as a user instead of building a bot?**

You would lose the interactive features. The Zoom Plugin's API Selection Guide (Anthropic's knowledge-work-plugins repository) lists eight features that the Zoom Chatbot API supports and the user-level Zoom Team Chat API does not: rich cards, buttons, forms, dropdowns, slash commands, webhooks, button click handling and form submissions. An approval message with `[Approve] [Reject]` buttons, for example, can only be built on the Chatbot API. What remains available through the Team Chat API is plain text, markdown and basic images.